**Where Claude's answers come from**

Claude, Anthropic's language model, has exactly two sources of knowledge about the world. One was baked into the model during training. The other is the current context, meaning the material that is part of the conversation at the moment Claude replies. A single chat answer can therefore draw on knowledge from training, on whatever the user put into the conversation, and on what the model looked up by itself.

*Knowledge from training.* The built-in part is called parametric memory, because it is stored in the model's weights, also known as its parameters. Nobody set out to build an encyclopedia. The facts that a large language model (LLM) can recite appeared as a side-effect of learning to predict text. Parametric memory is stronger on some things than on others, so a fact recalled from it is not always correct.

*What the user supplies.* When training alone does not cover a question, adding relevant material to the question can make the task noticeably easier for Claude.

*What Claude fetches.* Claude can also decide to obtain more context before it answers, for example by using a search tool instead of relying on parametric memory or on the context it already has. Context gathered this way is called agentic context, and Claude decides whether to gather it on every turn.

This picture explains most wrong answers. Incorrect information from an LLM is usually a side-effect of context that was missing, incorrect or low in quality. A user who does not know this may feel that the model is trying to deceive them, while a user who knows where the knowledge comes from can anticipate where a mistake is likely.